# The Zoom Video SDK on Linux: How the Zoom Plugin Frames Troubleshooting

The Zoom plugin is a partner-built Claude plugin in the GitHub repository anthropics/knowledge-work-plugins, intended for planning, building and debugging Zoom integrations. Among its files is a troubleshooting guide titled "Common Issues and Solutions", at `skills/video-sdk/linux/troubleshooting/common-issues.md`, which covers the Zoom Video SDK on Linux. Its topics are session join, audio, video, build and memory issues, SDK init error 7, the GLib main loop, threading, and a table of error codes.

Two of these topics concern the structure of the program itself. The first is event dispatching. The SDK internally uses Qt/GLib to dispatch events, so an application must run a GLib main loop. A loop of the form `while (running) { sleep(500ms); }` does not work: `onSessionJoin` and every other delegate callback (the methods through which the SDK notifies the application) will never fire. The second is threading. All Zoom Video SDK API calls must come from the GLib main thread. A call from a `std::thread` or any other background thread returns `ZoomVideoSDKErrors_Internal_Error`, error code 2.

Both rules appear again in the guide's quick diagnostic checklist, alongside checks on the environment. The build-related items ask whether the Qt5 libraries were copied from the SDK, whether the Qt5 symlinks were created, and whether `LD_LIBRARY_PATH` is set correctly. The code-related items ask whether all delegate methods are implemented, whether subscriptions happen in the correct callbacks, and whether heap memory mode is in use. The remaining items cover PulseAudio, the `~/.config/zoomus.conf` file, a valid and unexpired JWT, a session name that matches the JWT `tpc` claim, and a domain of `"https://zoom.us"` with the protocol included.